**The cowork-plugin-customizer skill: purpose and modes**

Anthropic's knowledge-work-plugins repository on GitHub contains a plugin called cowork-plugin-management, and one of its skills is cowork-plugin-customizer. The skill adapts a Claude Code plugin to a specific organization's tools and workflows. It covers two situations: setting up a generic plugin template for the first time, and tweaking or refining a plugin that has already been configured.

The skill depends on its environment. It requires the Cowork desktop app with access to two mounted plugin directories, `mnt/.local-plugins` and `mnt/.plugins`. When the plugin's directory cannot be found, the skill treats a remote container as the likely explanation and instructs Claude to abort with the message "Customizing plugins is currently only available in the desktop app's Cowork mode."

Templates mark the spots that need an organization's real values with placeholders that begin with `~~`. In the skill's examples, `~~Jira` becomes `Asana` and `~~your-team-channel` becomes `#engineering`. A recursive search of the plugin's Markdown and JSON files reveals them:

```
grep -rn '~~\w' /path/to/plugin --include='*.md' --include='*.json'
```

The result of that search, together with the user's request, selects one of three modes. Generic plugin setup is for a plugin that contains placeholders. Scoped customization is for a plugin without placeholders whose user has named a specific part to change, such as the connectors or one skill. General customization is for a plugin without placeholders whose user wants broad changes. A default rule settles the overlap: if placeholders exist, the skill chooses generic plugin setup unless the user explicitly asks to customize a specific part of the plugin.